**Why Tines chose Claude in Amazon Bedrock**

Tines, a workflow automation platform, chose Claude chiefly because it was available in Amazon Bedrock; Anthropic's case study calls this the deciding factor, since it addressed Tines' strict security requirements. Stephen O'Brien, who leads Product at Tines, explained that the company runs on Amazon Web Services (AWS), where Claude is offered. He said this lets Tines build on AI models "without networking over the public Internet, or introducing additional subprocessors of our users' data."